**PowerShell commands in `acceptEdits` mode**

With Claude Code's PowerShell tool enabled, the `acceptEdits` permission mode auto-approves four more commands: `Set-Content`, `Add-Content`, `Clear-Content`, and `Remove-Item`, together with their common aliases. This holds for in-scope paths, which are those inside the working directory or `additionalDirectories`, in sessions on your computer. The scope and protected-path rules that govern file edits and Bash commands in this mode apply to the PowerShell commands too, and `Remove-Item` goes through a check of its own.